A subagent invocation in Claude Code always creates a new instance. A subagent is a specialized AI assistant that runs in its own context window, and calling the same one twice doesn't continue the first run. To carry on with an existing subagent's work, ask Claude to resume it once it completes:

```text
Use the code-reviewer subagent to review the authentication module
[Agent completes]

Resume that subagent and have it analyze the authorization logic
[Claude resumes the subagent with full context from previous conversation]
```